Upgrade day stalls for a veterinary clinic's appointment-reminder writer. The developer wants the Java code to use a newly launched Claude model, types `Model.` in the editor, and finds no constant for it among the suggestions.

A missing constant does not block the change. In the Anthropic Java SDK, the typed `Model.*` constants lag behind model launches, while `MessageCreateParams.builder()` has a `.model(String)` overload that works for every model id. Pass the id as text, for example `claude-opus-5-6` for Claude Opus 5.6:

```java
import com.anthropic.models.messages.MessageCreateParams;

MessageCreateParams params = MessageCreateParams.builder()
    .model("claude-opus-5-6")
    .maxTokens(16000L)
    .addUserMessage("Write a friendly reminder for a cat's checkup on Tuesday.")
    .build();
```

The request is then sent as usual with `client.messages().create(params)`.